**Search Result Content Blocks and documents in tool results (Anthropic TypeScript SDK)**

Search Result Content Blocks gained support in the Anthropic TypeScript SDK with version 0.56.0, released on 2025-07-03. Version 0.59.0 (2025-08-08) also listed search result content blocks as an API feature. Support for documents in tool results was a separate addition, made in version 0.62.0 on 2025-09-10.